A veterinary clinic's booking bot turns owners' messages into JSON appointment records, and every so often `json.loads` fails on a reply that was supposed to follow a schema. The developer wrapped the call in a blanket `try`.

Structured outputs on the Claude API provide a better signal. Each response carries `stop_reason`, which says why generation ended. JSON output should be parsed only when the value is `end_turn`. The input of a strict tool (one marked `strict: true`) should be parsed or run only when the value is `tool_use`. Under any other stop reason, the output might not match the schema.

```python
import json
import anthropic

client = anthropic.Anthropic()

response = client.messages.create(
    model="claude-opus-5-6",
    max_tokens=1024,
    messages=[{"role": "user", "content": "Extract the pet's name: Biscuit needs a checkup."}],
    output_config={
        "format": {
            "type": "json_schema",
            "schema": {
                "type": "object",
                "properties": {"pet": {"type": "string"}},
                "required": ["pet"],
                "additionalProperties": False,
            },
        }
    },
)

if response.stop_reason == "end_turn":
    texts = [block.text for block in response.content if block.type == "text"]
    print(json.loads(texts[-1])["pet"])
else:
    print(f"No usable output: {response.stop_reason}")
```

This Python SDK check skips unusable replies before any parsing starts.